The Dragonboat plugin for Claude names delivery as one of its capability areas. Its marketplace listing makes four claims there: it lets coding agents build with context, it tracks progress, it closes the loop on documentation, and it automates certain outputs. The automated outputs are release notes, enablement and launch plans.